"Claude Code Live: Origin story, live demos, & best practices" is a technical webinar from Anthropic, available on demand. In it, the creators of Claude Code offer a behind-the-scenes look at the product, speaking directly about its development journey and the challenges that they overcame. The featured speakers are Cat Wu, Head of Product for Claude Code at Anthropic; Boris Cherny, Head of Claude Code at Anthropic; and Cal Rueb, a Member of Technical Staff at Anthropic. The webinar is listed at claude.com/resources/webinars/claude-code-live.